Partway through a long job, a podcast show-notes generator written in C# gets a `TaskCanceledException` while reading the agent's progress. Its developer catches the exception and posts the user's request again.

That workaround is wrong for Claude Managed Agents, the beta feature under `client.Beta` in the C# SDK. A session's event stream, which delivers events over SSE, can end or throw before the agent's turn is over, and `TaskCanceledException` is what it throws when it stalls. A lost stream therefore doesn't show that the turn has finished. The client should reconnect to the same session with a new stream, and it must not send the user message a second time.

A stream that ends quietly needs detecting too. Set a `done` flag on a terminated event, or on an idle event other than `requires_action`, and check it after the loop:

```csharp
if (!done) throw new IOException("The stream ended before the turn did; reconnect.");
```